**We lean heavily on prompt caching with Claude Sonnet 5.5. If some traffic goes to an Opus or Fable model, is the read percentage the same?**

It depends on which model and version you pick, because Claude cache reads are billed as a share of the base input price and that share varies:

- **5%:** Claude Sonnet 5.5, Claude Sonnet 5.6, Claude Opus 5.5, Claude Opus 5.6
- **2.5%:** Claude Fable 5.2, Claude Fable 5.1, Claude Mythos 5.2, Claude Mythos 5.1
- **10%:** other models

Moving to Claude Opus 5.6 keeps the 5% share, but on a $4 base input price rather than $2, so a read comes to $0.20 per million tokens instead of $0.10. Claude Fable 5.2, at 2.5% of $8, also comes to $0.20.